**Q: We run two sites. I take it Claude for Manufacturing gives each one its own dashboards, with no rolled-up page covering both?**

That's right. The plugin keeps one dashboard of each kind per site, so a plant with two sites has two Operations dashboards and two Quality Registers. There is no combined multi-site view yet.

The site appears in each dashboard's title and in every record key. Titles follow `<Site>: Operations Command Center` and `<Site>: Quality Register`. Keys follow the same idea, for example `Fairview_2026-08-31` for a production day and `Fairview_NCR-2026-0141` for an NCR (nonconformance write-up). Under the Claude for Manufacturing rules, a record never lands in another site's dashboard.